A request worded as "pitch new client", "new client presentation", "prospect presentation", "investment proposal" or "proposal for [client]" matches the triggers of one skill in Anthropic's GitHub repository anthropics/financial-services. These five phrases point to the work of drafting a professional proposal for a prospective client. The skill that declares them sits in the meeting-prep-agent plugin, and its front matter names it:

```
name: investment-proposal
```